**Q: I keep a workflow script in my project folder and had Claude run it from there. After I backgrounded my Claude Code session, asking for a relaunch got me `nothing to resume`. Did I break something?**

The script's location can explain it. When Claude starts a dynamic workflow run from the path of a script file outside `~/.claude/projects/`, and a file in your working directory is one such case, Claude can't relaunch that run in a background session. Whenever a relaunch in the background session fails with `nothing to resume`, the way forward is the same: ask Claude to start the workflow over as a new run.